Tobias, a firmware developer, signed in to the Code tab of Claude Desktop ten days ago for his WSL session. Today the `Sign in again to continue` card is back, on the same computer and with the same account and organization.

That is sooner than routine. For local, WSL, and SSH sessions, Claude Desktop normally asks up to about once a month for each account and organization on each computer. A second request within three weeks under those same conditions calls for a version check:

1. Tobias checks which version of Claude Desktop he runs.
2. If it's older than v5.11492.0, he updates it. If his organization turns off auto-updates, he asks his administrator for v5.11492.0 or later.
3. If the early prompts continue on v5.11492.0 or later, he contacts support.